A team lead sees an assistant do something useful once and wants it to happen every time, without filing a ticket to change a configuration.

Anthropic product counsel Molly Villagra handled this with a chat message. After Claude Tag, which brings Claude into chat tools like Slack, resolved a flagged newsletter item on its own, she tagged @Claude in the marketing legal review channel and wrote: "Your three bullets are good callouts, but they can all be verified by you. Will you try to verify these things in real time when you flag them in the future?"

At her request, Claude Tag added this to its set of instructions to follow in all future reviews. Anthropic's August 28, 2026 post "How Anthropic employees use Claude Tag" says this allows it to improve with channel feedback in real time.